`result.error.error.type` returns the error type for a failed request in a Claude API Message Batch when using the Ruby SDK. It applies to results whose `type` is `:errored`. The repeated `error.error` is intentional, since the value is nested two levels below the result.

```ruby
client.messages.batches.results_streaming(batch.id).each do |entry|
  result = entry.result
  puts "[#{entry.custom_id}] #{result.error.error.type}" if result.type == :errored
end
```